New hires at a birdwatching-guide startup get a one-page cheat sheet for each setting in the species-description service. One card covers the setting that makes Claude's answers leaner or more thorough, and its author wants to record which endpoint the published data handling status refers to.

That setting is the effort parameter on Claude Platform, sent on a Messages API request as `output_config.effort`. Its data handling status names exactly one applicable endpoint: `/v1/messages` with `effort`. For that endpoint, two statuses are given. HIPAA is marked eligible. Zero data retention is marked eligible with a condition, namely that restrictions apply to Covered Models.

Effort can also be set in Claude Managed Agents, on the agent's model object or in a session's model override, but no other endpoint appears in effort's data handling entry. The card should therefore name `/v1/messages` alone and carry the Covered Models caveat.